Client ID Metadata Documents, according to Model Context Protocol (MCP) proposal SEP-991 (created 2025-07-07, now a Final historical record), solve the "no pre-existing relationship" problem, where a client and server have never heard of each other. Pre-registration requires coordination, and Dynamic Client Registration (DCR) requires servers to manage a registration database. With an HTTPS URL as the client_id, the URL is both identifier and trust anchor. Clients publish metadata and servers consume it, with no coordination. Servers choose their own trust criteria without needing client changes, and the URLs are stable and auditable, unlike DCR's ephemeral IDs.